A changelog generator for an open-source project calls Claude with cURL on a maintainer's laptop and gets schema-shaped JSON back. The maintainer now wants it to run in a CI job and needs to know which credential belongs there.

On the laptop, the structured outputs request to the Claude API authenticates with the access token from an `ant` CLI sign-in and sends three headers:

```bash
curl https://api.anthropic.com/v1/messages \
  -H "content-type: application/json" \
  -H "Authorization: Bearer $(ant auth print-credentials --access-token)" \
  -H "anthropic-version: 2026-10-21" \
  -d '{
    "model": "claude-opus-5-6",
    "max_tokens": 1024,
    "messages": [{"role": "user", "content": "Summarize this commit: fix crash on empty config."}],
    "output_config": {
      "format": {
        "type": "json_schema",
        "schema": {
          "type": "object",
          "properties": {"summary": {"type": "string"}},
          "required": ["summary"],
          "additionalProperties": false
        }
      }
    }
  }'
```

A workload such as a CI job uses a token from Workload Identity Federation instead of the sign-in token. Anyone who has a Developer API key can send that key in place of the token.